**Q: I don't have Deno on my laptop. If I run all the Anthropic TypeScript SDK ecosystem tests, I'd expect a project that needs it to be skipped. Correct?**

Correct, with one exception. Each project's `project.json` has a `requires` field that lists the binaries that must be on `PATH`, for example:

```json
"requires": ["deno"]
```

If one of those binaries is missing, the runner skips the project. The exception is a project that you named on the command line, which is not skipped for a missing binary.

A second field can also cause a skip. When the optional `minNodeVersion` is set, the project is skipped on Node versions older than that.